**The Import button after a failed fetched import**

The **Import** button in the import wizard of Claude Desktop on third-party (3P) is the way to retry when you fetched your export by signing in to claude.ai, the import failed, and the button is still showing. Click it again without closing the wizard. Closing the wizard deletes the fetched export, and fetching is limited in how often you can do it. In any other case, start the import again from **Settings > Import & export**.